Tuning prompt caching in the middle of a live Claude API conversation is safe for replayed reasoning. A team might add a marker to a tool definition, strip markers from old messages, or move one to another block, and earlier thinking blocks still pass the preserved-thinking prefix check, which looks for edits to the conversation before each block. When a request diff shows only such changes, it can be recorded as checked and fine. The markers in question are the `cache_control` fields.